After his team redesigns a reporting screen, a UX researcher has three kinds of questions. He wants to know who the visitors are and which accounts are involved, what those people actually do in the product, and how the new screen and its controls are being used. His company keeps this information in Pendo, and he would like to work through it from Claude.

The Pendo connector for Claude covers all three. It gives access to visitor and account metadata, the descriptive information held about visitors and accounts. It lets him query user behavior. It also lets him analyze pages, features, and events, so the redesigned screen falls within its scope. He adds the connector through the "Add to Claude" link on its marketplace listing at claude.com/marketplace/plugins/pendo.